Claude Code can record a diff showing which files changed during a Bash command. To have that diff recorded in every permission mode, give the environment variable `CLAUDE_CODE_BASH_EDIT_DIFF` the value `1`; to disable the diff, give it `0`. Support starts at Claude Code v2.1.269. The `bashEditDiffEnabled` setting covers the same feature, and the variable overrides it.

```json
{
  "env": {
    "CLAUDE_CODE_BASH_EDIT_DIFF": "1"
  }
}
```